**Q: How do I hand my Slack and Linear logins to a Claude Managed Agent's MCP servers? And will I be rotating tokens by hand?**

Use a vault, which is where Claude Managed Agents stores credentials. Reuse one you already have or make a new one with `vaults.create()`. Then call `vaults.credentials.create()` once for each MCP server the agent declares, which means two calls in your case: one for Slack and one for Linear.

Each MCP credential is paired with its server by URL, so the credential's URL has to match that of the server declared on the agent. As for upkeep, MCP credentials refresh automatically. Credentials are also write-only, meaning you can't read a value back after storing it.